**Q: I want unbuffered tool-argument streaming from the Claude API. Where does the switch go, on the request or somewhere else?**

It goes on the tool definition. The feature is called fine-grained tool calling, and you enable it per tool by setting `eager_input_streaming` to `True`. In Python, if `save_article_schema` is the dictionary that defines your tool, copy it and add the key:

```python
tools=[{**save_article_schema, "eager_input_streaming": True}]
```

Pass that list as your tools. Argument chunks for the tool then arrive as soon as Claude generates them. The setting disables the API's JSON validation, so be ready to handle invalid JSON in your code.